A relative path that fails can be replaced by an absolute one when launching the Model Context Protocol (MCP) Kotlin tutorial client. Each kind of server also needs its runtime and extension to match: a `.jar` Java server needs java, a `.js` Node.js server needs npm, and a `.py` Python server needs uv. Windows users write the path either as `C:/projects/...` or as `C:\\projects\\...` with the backslashes escaped. These checks, plus rereading the path for mistakes, are the troubleshooting steps for server path issues.

```bash
# Relative path
java -jar build/libs/kotlin-mcp-client-0.1.0-all.jar ./server/build/libs/server.jar

# Absolute path
java -jar build/libs/kotlin-mcp-client-0.1.0-all.jar /Users/username/projects/mcp-server/build/libs/server.jar
```